**Q: Isn't it pointless to keep optimizing once an eval is nearly maxed out? Our summarizer on the Claude API starts at 97%, so I was going to cancel the tuning rounds.**

Those rounds can still pay off, only in a different place. A hillclimb, which means repeatedly changing a prompt or configuration and measuring each change against the eval, will mostly move cost or latency when the baseline already scores about 95% or more. The eval has too little room left to separate better outputs from slightly worse ones, but a cheaper or faster configuration is a useful result. Tell everyone involved before the first round that cost and latency are the likely gains, so that nobody goes in expecting a higher quality score.